**A customer session on building with Claude Opus 4.6**

Anthropic introduces its webinar "Building Products on Claude Opus 4.6 — A Customer Success Story with Shortcut and Hex" with the claim that the Claude Opus 4.6 model "changed the game" for some of Anthropic's startups. The session then turns to two companies, Shortcut and Hex, whose product builders describe their experience with the model directly.

Part of the material is demonstration. Shortcut gives one live product demo and Hex gives another, each showing how the company built Claude Opus 4.6 into its product. Anthropic states that the workflows and the results on display are real.

Another part is reflection, listed under the heading "Honest lessons learned." Here the teams cover the things that surprised them, the approaches that did not work at first, and the decisions that got the most value out of Claude Opus 4.6. The program also includes a Q&A with practitioners, in which questions go to the two product builders and to a member of Anthropic's team.

Anthropic addresses the webinar to two kinds of viewer: those who are evaluating Claude Opus 4.6 for their product, and those who are already building on it. Its stated promise to both is a set of concrete, practitioner-level insights that they can apply immediately.